Finding out which data and metrics one has available, tracing an answer back to its definitions and sources, and investigating an open-ended question end to end are three of five uses given for a data plugin in the Claude marketplace. The other two are putting questions to governed business data and asking follow-ups within the same line of analysis. All five come from the listing for WisdomAI.